**I think a Claude Code plugin command can allow a whole MCP server at once with an asterisk instead of listing each tool. Is that true?**

Yes. A wildcard in the `allowed-tools` frontmatter of a command pre-allows every tool from one MCP (Model Context Protocol) server:

```markdown
---
allowed-tools: ["mcp__plugin_asana_asana__*"]
---
```

This line covers all tools of the `asana` server in an Asana plugin. The tool-usage reference in the plugin-dev toolkit's mcp-integration skill attaches a warning, though. It labels the option "Use Sparingly" and cautions: "Only use wildcards if the command truly needs access to all tools from a server." A command that only creates tasks would list `mcp__plugin_asana_asana__asana_create_task` by its full name instead.